**Q: We're a small nonprofit, and one of our funders uses Grant Guardian. Do we have to redo our financials in some special template first?**

You don't. As Anthropic's case study describes it, Grant Guardian, the financial review tool built by the Patrick J. McGovern Foundation, accepts nonprofits' financial materials regardless of format and doesn't require nonprofits to reformat them. Inside the tool, Claude is used to process the varying document formats, extract key metrics and identify relevant financial indicators. It then organizes those metrics into standardized profiles that match each funder's specific criteria and values. The standardizing happens on the tool's side, after the materials are submitted.